**Q: `leaveSession()` and `closeSession()` in Zoom's UI Toolkit are just two names for the same call, aren't they?**

No, they differ in what happens to the interface. In the Zoom Video SDK UI Toolkit, `closeSession()` ends the session and removes the UI, while `leaveSession()` leaves without destroying the UI. The ui-toolkit skill of the Zoom plugin in Anthropic's knowledge-work-plugins repository lists both among four core methods. The other two are `joinSession()`, which starts a video session, and `destroy()`, which cleans up the UI Toolkit instance.

```javascript
uitoolkit.joinSession(container, config);
uitoolkit.closeSession(container);
uitoolkit.destroy();
```

One of the skill's rules is to always call `destroy()` on cleanup.